**I picked a voice the first time I talked to Claude on my computer and now I'm tired of it. Am I stuck with it?**

No. Claude presents several voice options when you first start voice mode, its beta feature for spoken conversations on all plans, and you can change your choice later. On the web and desktop:

1. Go to **Settings > General**.
2. Scroll down to **Voice settings**.
3. Select the voice you prefer.

Clicking an option plays a preview so that you can hear it, and clicking the same option a second time stops the preview.